`mp-webhooks` is the skill that handles webhooks in the Mercado Pago plugin for Claude Code. As the Claude marketplace listing describes it, the skill offers two things. One is a receiver scaffold, meaning starter code for the endpoint that accepts webhooks, validated with HMAC (hash-based message authentication code). The other is diagnostics. It belongs to the set of four skills that the plugin's single agent routes to.